**Producing the final protocol file**

The finished deliverable, `waypoints/protocol_complete.md`, is built by joining every section file into one protocol document. Doing this right away is optional: someone who leaves after Step 4 still has the sections saved and may come back at any time to complete the joining. The instructions for it live in `references/05-concatenate-protocol.md`, the file that defines Step 5 of Anthropic's clinical-trial-protocol skill in the anthropics/healthcare repository on GitHub.